Qualifying for Zero Data Retention (ZDR) on Claude Opus 5.6 without any bucket is possible for eligible customers on Amazon Bedrock. Customers there who do have a bucket might find that data from Claude Opus 5.6 isn't written to it. AWS is the channel for getting access on Bedrock, and a Business Associate Agreement (BAA) with Anthropic currently makes the offering unavailable on that platform. The offering in question is the Enterprise Frontier Safeguards (EFS) beta.